Sofia is setting up automatic releases for her MCP (Model Context Protocol) server and has to choose how the pipeline proves who it is when it logs in. She wants the option the project itself recommends.

For the MCP Registry (currently in preview), the recommended method from GitHub Actions is OIDC (OpenID Connect) authentication. The job needs two permissions: `id-token: write`, which is required for OIDC authentication, and `contents: read`.

```yaml
jobs:
  publish:
    runs-on: ubuntu-latest
    permissions:
      id-token: write # Required for OIDC authentication
      contents: read
```

After the `mcp-publisher` tool has been downloaded and verified, the login step is one command with no token argument:

```yaml
- name: Authenticate to MCP Registry
  run: ./mcp-publisher login github-oidc
```

Sofia follows it with `./mcp-publisher publish`.